Four details pin down what went wrong in a Zoom Phone integration: the HTTP status, Zoom's `code`/`message`, the name of the endpoint or event, and a sample payload. The state of the account should be collected early as well, meaning license assignment for Zoom Phone, user enablement, admin permissions and the site/queue scope. The partner-built Zoom plugin for Claude (anthropics/knowledge-work-plugins) lists these as the "Exact failure" and "Account posture" ask-first items of its reference "Forum-Derived Top Questions (Phone)".